Admin-managed marketplaces let a firm provision plugins, skills, and connectors centrally in both Claude.ai and Claude Cowork, rather than having them installed per user. Anthropic's Claude for legal adoption roadmap offers them as the way to set firm-wide policies and guardrails. IT gets a single place to control which workflows are available and which approval steps are required before output moves downstream.